Why would the caveats for image tasks matter to someone who only sends Claude reports and contracts? The reason is the way those files are read. When Claude receives a PDF, it processes the pages as images, so the job is a vision task like any other and is bound by the same limitations and considerations. Claude Platform's PDF support is built on Claude's vision capabilities, and that dependency explains the shared constraints.